Before merging a change to a password-reset form, Fatima, a QA engineer, wants to call her team's security checker herself. She knows that the file in the Claude Code plugin says `name: security-reviewer`, but she is unsure what to type.

The checker is a subagent, a separate assistant with its own instructions and context window, defined by a Markdown file under the plugin's `agents/` folder. Its full name includes the plugin's name as a prefix. In a plugin called `my-plugin`, the subagent with `name: security-reviewer` is named `my-plugin:security-reviewer`.

To invoke it, Fatima writes `@agent-` followed by that full name:

```text
@agent-my-plugin:security-reviewer
```

Claude can also delegate a task to the subagent and get the result back. The `@agent-` form is how Fatima, as the user, asks for this particular reviewer.